**Q: Can I trust the SDK and API names in the Zoom plugin's macOS Meeting SDK skill docs and ship with them as written?**

Check them first. The Meeting SDK macOS 5-Minute Preflight Runbook, a file in the partner-built Zoom plugin in the anthropics/knowledge-work-plugins repository, warns that SDK and API names can drift by version. It says to validate the current names against the docs or the raw docs before release. The official docs it points to are https://developers.zoom.us/docs/meeting-sdk/macos/ and https://marketplacefront.zoom.us/sdk/meeting/macos/annotated.html. The raw docs are the ones it lists as being in the repo:

```
raw-docs/developers.zoom.us/docs/meeting-sdk/macos/
raw-docs/marketplacefront.zoom.us/sdk/meeting-sdk/macos/
```